"Use account memory" is a setting under Memory on a Claude project's page; turning it off keeps the project's memory separate. Each project has its own memory. While working in a project, Claude uses that memory alongside the user's memory from chats outside of projects, but not memory from other projects. New memory is saved to the project, and if the user has memory turned on, Claude can reference it in chats outside of projects too. On Team and Enterprise plans, owners control whether memory is available.